Before a team starts iterating on a Claude API prompt or configuration against an eval (a process called hillclimbing), it should look at the spread of existing scores. Should the starting point already sit near 95% or above, strong systems can no longer be told apart, and the gains to expect are mainly in cost or latency. Those gains have value, but the team should be told beforehand that quality is unlikely to be what moves. This review is what Claude Platform's eval health checklist names difficulty headroom.